**Q: If several agents cost more than one, how should I decide whether to use them, and does Anthropic offer anything hosted for the orchestration?**

Anthropic's advice, in "Building multi-agent systems: When and how to use them" (January 23, 2026), is to reserve multi-agent architectures for cases where they provide clear benefits that justify the additional cost. It ties those cases to three constraints: context from one subtask pollutes another, independent subtasks can run in parallel, or specialized tools and prompts would conflict inside one agent. On the hosted option, the article notes that managed infrastructure can also handle this for developers, and it points to multiagent orchestration in Claude Managed Agents.